Before scripting Claude's behavior in Slack, confirm that the organization is a Claude Enterprise organization, since no other kind has access. Next, put an Enterprise Admin API key in `ANTHROPIC_API_KEY`, and build the Python client as shown:

```python
client = anthropic.Anthropic()
```

Calls then go through `client.beta.organization.claude_tag`. The feature behind those calls is the Claude Tag API, which has beta status and the beta header `experimental-claude-tag-2026-10-21`.